A shift-scheduling assistant's developer keeps editing a request body, hunting for the flag that will let a workspace use the company's Amazon S3 bucket. The error stays the same: `baa_confirmation_required`.

The fix for this one is in the Claude Console. The Admin API returns that code when the organization has a Business Associate Agreement (BAA). It can come back when attaching a customer-owned bucket under Enterprise Frontier Safeguards (EFS, in beta), or when creating a workspace with the bucket already attached. To resolve it, turn on EFS in the Claude Console and select the checkbox about protected health information. A Create Workspace request that returns this code leaves no workspace behind. An attach request that returns it changes nothing, unless its `message` lists changes that were saved.